**Claude Tag sync: what to send for reply mode when the config omits it**

*My sync nulls out every Slack channel setting that the repo doesn't declare. Channels with a stored reply mode come back with a 400. Why?*

The reply mode, which sets how Claude takes part in a channel, can't be cleared. A Claude Tag API request that clears a stored reply mode returns `400`. It's an exception to the usual sync rule of clearing undeclared settings.

Leave the reply mode out of the request unless your configuration declares one. An omitted setting keeps its value. The fix matters for the whole update, because when the API rejects one setting for a channel, it stores none of them. The Claude Tag API is in beta for Claude Enterprise organizations only.